**`%~1` in Windows credential helper scripts for Claude Desktop on 3P**

`%~1` is how a Windows `.cmd` or `.bat` credential helper script reads an argument without its surrounding double quotes. It matters in Claude Desktop on 3P (third-party mode) because such a script receives each entry of `inferenceCredentialHelperArgs` wrapped in double quotes. That key is the ordered array of arguments passed to the helper, the script that prints the inference credential.

```bat
%~1
```